**Configuration review: allowed hosts for a Claude Tag AWS role connection**

An admin connected an IAM role to Claude Tag so that Claude could read the S3 bucket `example-reports` in `us-west-2`. The connectivity check had already passed, and **Allowed AWS hosts** looked like this:

```text
*.s3.us-west-2.amazonaws.com
sts.amazonaws.com
```

*The plain S3 host is missing.* A wildcard matches subdomains and nothing else. The first entry admits `example-reports.s3.us-west-2.amazonaws.com` but not `s3.us-west-2.amazonaws.com`. The AWS CLI and SDKs use both address forms for S3, so each region needs the pair. Had the bucket been in `us-east-1`, the list would also need `*.s3.amazonaws.com`, the older global address that some tools still use there.

*The STS host should go.* It was needed only for the connectivity check. Claude's sign-in to the role goes to the AWS Security Token Service from Anthropic's side and never depends on this list. Keeping the entry carries a risk: if the role is allowed to assume another role, the credentials AWS returns can be read in Claude's sandbox.

The corrected list:

```text
s3.us-west-2.amazonaws.com
*.s3.us-west-2.amazonaws.com
```

Both hosts end in `.amazonaws.com`, which the field requires of every entry. These hosts serve all AWS accounts, not only this one, which is a reason to list just what the work needs. The admin makes the change in the **Edit connection** dialog, reached from the connection's row on the **Claude's connectors** tab.

*Claude hasn't been told the role's purpose.* The host list permits traffic but describes no task. Adding a line to the custom instructions of the scope where the connection applies fixes that:

```text
Use the AWS CLI to read the S3 bucket example-reports in us-west-2. AWS access is already set up.
```